An architecture firm's proposal writer has the same formatting procedure copied into five different system prompts, and the copies are drifting apart. The developer wants one reusable package.

Agent Skills on the Claude API fit that goal. They are reached in two ways: through the `/v1/skills` endpoint, and through `/v1/messages` requests that include `skills`.

The data handling is identical on both routes. Skill data is retained according to Anthropic's standard policy, and Agent Skills are eligible for neither zero data retention (Legacy ZDR or the beta Enterprise Frontier Safeguards form, EFS ZDR) nor HIPAA readiness. Using `/v1/messages` doesn't change this, even though standard Messages API calls are eligible for both. An organization with one of these arrangements can't rely on the API to block Skills, and under ZDR any data that Skills handle falls outside the arrangement.